A web developer has just launched twelve new product pages for a garden-supply shop. The owner keeps asking when the pages will be sent to the search engines, and she wants more than one engine covered. The developer would like to handle this from Claude.

According to its listing in the Claude marketplace, the Hermoso SEO & AI Search plugin can submit pages to three destinations: Google, Bing and IndexNow. Submission is one part of the plugin's stated purpose, which is getting a website found in search engines and named in AI answers. It sits alongside other listed tasks, including auditing pages, researching keywords and writing structured data. The developer can therefore tell the shop owner that, going by the Hermoso listing, the new pages can be submitted to Google, Bing and IndexNow through this one plugin.